**Retiring an instruction without touching the past**

A support bot on the Claude Messages API was told ten turns ago to quote prices in euros, and it now needs dollars. Rewriting that old entry costs the cached prefix from there forward and, where the model has preserved thinking, leaves all subsequent thinking blocks invalid, which can end in a 400 error. The fix is to append another mid-conversation system message about dollars. Had the euro note been meant for a single reply, it should have gone in originally as a turn-scoped system message (`clear_at: "next_user_message"`, beta, header `mid-conversation-system-clear-at-2026-08-21`) and stayed in the array.